**Noticing that the agent declined or failed**

Waiting passively is not enough to learn that an agent has refused in Claude Managed Agents with async tools. The report of a refusal rides on an idle, and that idle may never be sent, so a session that stays `running` without activity can call for a `user.message` or a `user.interrupt` from you. Errors surface through `session.error` events. On every idle, even one whose stop reason is `requires_action`, test whether `stop_details.type` is `refusal`.